**Q: I have `google-genai` installed for the embedding side of my Claude RAG project. What arguments does the client take so that it works with Vertex AI?**

The setup in the Claude Academy course on Claude with Google Cloud's Vertex AI passes three arguments to `genai.Client` in the Google GenAI SDK for Python:

```python
from google import genai

client = genai.Client(
    project="YOUR_PROJECT_ID",
    location="global",
    vertexai=True
)
```

Replace the `YOUR_PROJECT_ID` placeholder with your own project ID. The course sets `location` to `"global"` and `vertexai` to `True`. With this client you can call `client.models.embed_content` with the `text-embedding-005` model to generate embeddings, the numerical representations of meaning that semantic search uses in a RAG (retrieval-augmented generation) pipeline.